Signing developers in to Claude apps gateway with their Google Workspace accounts depends on a redirect URI whose path is `/oauth/callback` on the gateway's own host, over HTTPS. For a gateway served at `claude-gateway.internal.example.com`, the full value is:

```
https://claude-gateway.internal.example.com/oauth/callback
```

The general form is `https://<gateway-host>/oauth/callback`. The place to set it is an OAuth 2.0 client of the web-application type, which is a prerequisite for using Google Workspace as the gateway's identity provider.